**Q: I've built eval harnesses before. How does the Cookbook RAG guide decide whether a final answer is right, and what format does the grader emit?**

The end-to-end evaluation in the Claude Cookbook guide "Retrieval augmented generation" (July 2, 2024) hands the decision to a Claude model serving as judge, which was Claude 3.5 Sonnet in the recorded run. The judge sets the pipeline's response, called the Generated Answer, against a reference called the Correct Answer. It responds in XML with this shape:

```xml
<content>
<explanation>...</explanation>
<is_correct>true</is_correct>
</content>
```

Reasoning comes first, inside `<explanation>`, and the verdict follows in `<is_correct>`. This check is separate from the retrieval metrics, because the guide measures the retrieval pipeline and end-to-end performance independently.